Change management sign-off, release authorization, and control over edits to protected paths are human approvals that an organization may need to keep when Claude Code does the work. Two groups share the job of preserving them. First, engineering leadership sits down with change management and compliance and writes out which approvals must survive. Next, a platform engineer turns each item into a script that allows, asks, or blocks before Claude acts. These scripts are Claude Code hooks serving as approval gates, and the gate itself fixes what evidence counts as approval: an approved change ticket, for example, or a release manager's sign-off.